A developer at a furniture manufacturer has finished the read-only half of an internal panel that shows Claude's Slack settings. The new Save button fails, and she assumes her key is short of a permission. The `403` response carries the code `claude_tag_writes_not_enabled` and this message:

```text
changes through the Claude Tag API are not enabled for this organization
```

This code describes the organization. It can only read through the Claude Tag API, the beta offered to Claude Enterprise organizations, which explains why the panel's views load while saving fails. A key without the `write:claude_tag` scope would produce a different code, `api_key_scope_missing`.

Her next step is to ask the Anthropic account team what the organization can change.